A warehouse-scheduling agent fails intermittently with a 400. To limit consultations, the code drops the second-opinion model from the tool list after the first request, and the failure appears whenever that first response ended before the consultation finished.

The cause is a pending call to the Claude API advisor tool (beta `advisor-tool-2026-03-01`), the server-side tool through which the request's model consults another model. An advisor call can be pending after `pause_turn`, or when there is a `tool_use` in the same turn. While it is pending, any request that omits the advisor tool from `tools` returns a 400.

The fix is to keep the advisor definition in `tools` on the follow-up request. Since removal also invalidates thinking blocks already in the history, the safer place to drop the advisor is the start of a new conversation.